**I manage an Enterprise organization on Claude. My understanding is that memory is optional and that an admin like me can switch it off for everyone. Is that correct?**

Yes, on both counts. Memory, the Claude app feature that Anthropic introduced on September 11, 2025 so that Claude remembers projects and preferences across conversations, is fully optional. Individual users have granular controls for managing what Claude remembers. At the organization level, Enterprise admins can choose to disable memory, and they can make that choice at any time, so the decision is not tied to the moment of set-up.